`REVIEW.md` in the anthropics/anthropic-sdk-go repository, which holds the Anthropic SDK for Go, asks reviewers to report as Important a fix made to one copy of logic that exists more than once. It gives the same rank to a behavior change with no test that fails before it and passes after. It also flags a hand-written list of fields, variants or names that generated code also carries, when a missed member would cause a bug and the list has no tripwire test.